Having zero data retention (ZDR) in place is no guarantee of access to Claude Opus 5.6 (`claude-opus-5-6`) on those terms. Depending on the organization, the model may be unavailable under the arrangement, may wait on an approval, or may require accepting terms. That uncertainty applies to any ZDR arrangement that isn't Enterprise Frontier Safeguards ZDR, so such an organization should check whether it can use the model ahead of shifting traffic. These other arrangements are collectively called Legacy ZDR.